**Questions and answers on the Claude Code plugins launch**

*What did Anthropic announce, and when?*
On October 9, 2025, Anthropic announced that Claude Code supports plugins, which are custom collections of slash commands, agents, MCP (Model Context Protocol) servers, and hooks that a single command installs.

*Who could use them at launch?*
All Claude Code users could, with the feature in public beta.

*Where are plugins installed, and where do they run?*
Installation happens directly within Claude Code through the `/plugin` command. Plugins work across the terminal and VS Code.

*What role did Anthropic give plugins going forward?*
The company wrote that "plugins will be our standard way to bundle and share Claude Code customizations." It added that it would continue to evolve the format as it adds more extension points, its term for the mechanisms such as hooks and slash commands that users employ to customize Claude Code.

*What might a developer share in a plugin?*
Anthropic's use cases include productivity workflows like debugging setups, deployment pipelines, or testing harnesses. Teams that connect internal tools and data sources through MCP servers can use plugins with the same security and configuration protocols to speed up that work. Framework authors or technical leads can bundle multiple customizations that work together for specific use cases.

*Did Anthropic build any plugins itself?*
Yes. It developed examples for PR reviews, security guidance, and Claude Agent SDK development, along with a meta-plugin whose job is creating new plugins.